**Making a record of paused agents while the current database is live**

A restore wipes out pauses newer than the backup, so a self-hosted Claude Managed Agents administrator writes down beforehand which agents are paused or on their way to it. If nothing is serving requests, bring up just the servers of the new release; if even that fails, the record has to wait until the backup is restored. Kubernetes deployments take a second reading immediately before the servers go down. The record consists of agents with a `status.type` of `paused` or `pausing`, gathered across all pages of `GET /v1/agents?include_archived=true`.